**Keeping each vendor's paperwork in one folder**

Onboarding documents are easier to find when each vendor has a dedicated folder. Claude can make that folder, move or copy the documents into it, and write new files alongside them. One such request is "Create a folder called Meridian-Solutions in ~/Documents/Vendors and move the MSA there. Also save a copy of their contact details as a text file." Here MSA means Master Service Agreement. Claude performs this kind of local file organization in Cowork.